For a project's conversation and its threads in the new projects experience, the place where a session runs has no effect on which Compliance API family holds it. A Claude Enterprise reviewer queries the remote session endpoints in every case, with the caveat that this coverage is in beta. In responses, the product identifier `product_surface` carries the value `claude_projects` for these sessions.